**`sessions.delete`, `environments.*`, `vaults.*`, `credentials.*` and `sessions.resources.add`**

These Claude Managed Agents endpoints have no matching tools in the TypeScript MCP server quickstart, `managed-agents/mcp-server-typescript` in the anthropics/claude-quickstarts repository, and the omission is deliberate. The quickstart gives a reason for each group. `sessions.delete` and `environments.*` are destructive infrastructure operations. `vaults.*` and `credentials.*` deal with secrets. `sessions.resources.add` needs tokens or file IDs that the chat user won't have.